**Parallel codebase changes in a project without git**

A project that isn't a git repository can still have Claude Code carry out a large change in parallel across isolated worktrees, on two conditions. The worktrees must be created by a `WorktreeCreate` hook, and the installed Claude Code version must be at least v2.1.281. These conditions belong to the bundled `/batch` skill. In a git repository, the repository itself meets the requirement of `/batch`, so the hook isn't needed.